The timeline puzzles the operations engineer at an architecture studio: the service holding the studio's encryption key went offline at 14:00, yet staff kept talking to Claude Enterprise for most of an hour before typed and spoken messages began failing.

That pattern matches customer-managed encryption keys (CMEK), where the key lives in the customer's own key management service (KMS). When Anthropic can't reach the key, during a KMS outage for example, requests that store data under the key might still succeed for up to 1 hour. After that they fail until Anthropic can reach the key again. On Claude Enterprise, the affected requests include messages in chat and in voice mode.

The delay doesn't point to a second problem. The engineer's job is to bring the KMS back, and the first hour shouldn't be counted on, since requests only might succeed.